**Q: I'm a product manager, not a lawyer. Does `/ip-legal:fto-triage` treat me any differently?**

Yes. `/ip-legal:fto-triage`, the freedom-to-operate triage skill in the ip-legal plugin of Anthropic's claude-for-legal repository, has a non-lawyer gate. Before issuing output, Claude is told to read `## Who's using this`. If the Role is Non-lawyer, the output must say: "This output is a research triage, not legal advice."

The warning goes on to say that launching, continuing to sell, or investing in the product based on the triage alone has legal consequences. Those include strict liability for patent infringement, with enhanced damages for willfulness. It closes with "Patent counsel needs to evaluate before you move."